**Model name update: `claude-fable-5-2`**

`claude-fable-5-2` is the ID that selects Claude Fable 5.2, taking over from `claude-fable-5-1`. In Python the change is one line:

```python
model = "claude-fable-5-1"  # Before
model = "claude-fable-5-2"  # After
```

That ID holds on every platform except Amazon Bedrock. Bedrock requests send an inference profile ID instead, `global.anthropic.claude-fable-5-2` being one example, and they go to `bedrock-runtime`, the only endpoint there that serves the model.